# Interview guide: five questions for a Claude API integration engineer

These questions test whether a candidate understands refusals, retries and caching on Claude Platform. Each is followed by what a strong answer contains.

**1. Your code wraps every Claude API call in exception handling. What can still slip through?**
A classifier refusal. Some Claude models have safety classifiers that can decline a request, and the decline is delivered as a normal response. No error occurs, so code that only handles errors treats the request as an ordinary success.

**2. Who can retry the refused request on another model?**
There are two options. Client-side fallback is middleware in the Anthropic SDKs that retries on the fallback models you list. With server-side fallback, the API performs the retry on a fallback model within the same call and returns one response.

**3. What does prompt caching do, and how long does an entry last?**
It reuses a prompt prefix cached from a recent request, which reduces processing time and cost. The default lifetime is 5 minutes, and each use of the cached content refreshes it at no extra cost.

**4. A long cached conversation is refused and retried on a different model. Which feature addresses the bill?**
Fallback credit. The retry is billed as if the conversation had been on the new model from the start, so the prompt-cache write is not paid twice.

**5. How would you trace requests and tool calls in production?**
With OpenTelemetry, which covers Messages API requests, tool uses and Managed Agents sessions. A complete answer names both span sources. SDK tracing is emitted by the Anthropic SDK in the application, for each request it sends and each tool its tool runner runs. API tracing is sent by the Claude API to your observability platform, for each model request and tool use that the API runs.